If turns to a gateway fail in a third-party Claude Desktop deployment, look at whether the gateway's certificate lists a DNS name that the company certificate authority (CA) allows. Where the CA limits DNS names, the app began refusing certificates that hold IP addresses and no DNS name, if the common name is an IP address or a domain outside what the CA permits. Adding an allowed DNS name to the certificate ends the failures. This stricter certificate check shipped in v5.11492.5 on 2026-11-13.